**Q: I've heard the reg-gap-analysis skill in claude-for-legal's AI Governance plugin doesn't stamp every citation from the model's own knowledge with one generic "verify" label, but grades them. Correct?**

Correct. Model-knowledge citations get one of three tiers:

- `[settled]` marks stable, well-known references unlikely to have changed, such as GDPR Art. 22, Regulation (EU) 2024/1689 as the EU AI Act, and the Colorado AI Act as C.R.S. § 6-1-1701 et seq. These should still be verified before filing, at lower priority.
- `[verify]` marks real citations that should be checked, including delegated or implementing acts, regulator guidance, standards, enforcement actions, case holdings, thresholds, effective dates, phase-in provisions and harmonized-standards references.
- `[verify-pinpoint]` marks pinpoint citations, such as specific article numbers, which should always be verified against a primary source.